**How do thinking blocks themselves differ between Claude Haiku 4.5 and Claude Haiku 5.5?**

*I already switched the request to adaptive thinking. I'm asking about the blocks: what they contain and how long they stick around.*

There are two differences to plan for.

The first is retention. Claude Haiku 4.5 keeps only the latest turn's thinking blocks in context, while Claude Haiku 5.5 keeps blocks from earlier turns too. Those retained blocks add input tokens to later requests. Thinking block clearing is the feature that removes the older ones.

The second is content. By default, each Claude Haiku 5.5 thinking block has an empty `thinking` field and carries only a `signature`. To receive summarized thinking as on Claude Haiku 4.5, send `thinking: {"type": "adaptive", "display": "summarized"}`.